Marcus manages a fraud operations team and wants to count how often his reviewers overrule the agent. His spreadsheet holds only final outcomes, so the agent's original suggestion is lost.

The Claude Cookbook's MongoDB fraud review agent for Claude Managed Agents stores both. Each time a decision is recorded, the Python handler inserts one document into `transaction_decisions` and one audit event into `audit_events`. The event type depends on whether a human was involved:

```python
if escalated:
    audit = build_audit_event(
        "escalated_to_human",
        transaction_id,
        decision_id=decision_doc["decision_id"],
        severity="warning",
        event_data={"human_decision": decision, "recommended_decision": recommended_decision},
    )
else:
    audit = build_audit_event(
        "decision_stored", transaction_id, decision_id=decision_doc["decision_id"]
    )
```

`build_audit_event` is the cookbook's helper for shaping the audit document. Marcus can compare `human_decision` with `recommended_decision` on the `escalated_to_human` events, which carry severity `warning`; all other cases log `decision_stored`.